Fields named with a leading `Of` and tagged `json:"...,inline"` hold the primitive values of a response union in the Anthropic Go SDK. A response union is a flattened struct that gathers all possible fields from each object variant. When the union can also contain primitive values, those `Of` fields appear in the same struct, right alongside the object properties. Request unions follow a different layout: there each variant has an `Of` field, and only one of them can be non-zero.